Swapping `claude-fable-5-1` for its verified-access counterpart changes nothing about price per token, limits or capabilities, but it does affect code that modifies past turns. On the Claude API, Foundry and Vertex, the check on edited history is on by default for that counterpart, Claude Mythos 5.1 (`claude-mythos-5-1`). It is now the previous Mythos, so fresh work goes to Claude Mythos 5.2 where access exists, or to Claude Fable 5.2 otherwise.